**I committed `extraKnownMarketplaces` to our repo's Claude Code settings. Does it kick in the moment someone opens the project, and is the timing the same for the managed allowlist?**

The timing differs. `extraKnownMarketplaces`, which registers missing plugin marketplaces, depends on where the key is set. From a repository's settings files, like yours, Claude Code applies it only after the workspace trust dialog. From user settings or managed settings, it applies immediately, without waiting for that dialog.

`strictKnownMarketplaces`, the allowlist that lives only in managed settings and blocks marketplace additions that aren't listed, is enforced before network and filesystem operations. Claude Code checks it on marketplace add and on plugin install, update, refresh, and auto-update.